**Scope of the Anthropic Terraform provider's organization resources**

The organization resources of the Anthropic Terraform provider are backed by the Admin API and cover these objects:

- Workspaces and workspace members
- Service accounts and federation rules
- Encryption keys
- OpenTelemetry destinations

They don't span the whole Admin API. The remainder, with Developer API keys, invites, and usage reports as examples, is reached by calling the Admin API directly.